`browser_toolset_20260801` is a client toolset from Anthropic whose working area is the viewport of a browser, meaning the visible area in which a page is shown. That browser is hosted by the developer's application. Within the viewport, the toolset reads four things: the accessibility tree (a structured description of the page's content), the page's elements, its forms, and the tabs.